# Troubleshooting: a plugin skill does not run in the Claude Agent SDK

**Symptom.** You passed a Claude Code plugin in the Agent SDK's `plugins` option, but its `greet` skill seems to be unavailable.

**Start with the init message.** This system message lists what the session loaded. In Python it is a `SystemMessage` whose `subtype` is `"init"`. Add this check inside your `async for` loop over `query()`:

```python
from claude_agent_sdk import SystemMessage

if isinstance(message, SystemMessage) and message.subtype == "init":
    print(message.data.get("plugins"))
    print(message.data.get("skills"))
    print(message.data.get("slash_commands"))
```

In TypeScript, test `message.type === "system" && message.subtype === "init"` and read `message.plugins`, `message.skills` and `message.slash_commands`.

**The plugin is listed, and so is the skill.** Compare the name you sent with the name in the list. Plugin skills carry the plugin's name as an automatic prefix that avoids conflicts, so the entry reads `my-plugin:greet` and the prompt should be `/my-plugin:greet`.

**The plugin is absent, and you installed it with the CLI.** A plugin added with a command such as `/plugin install my-plugin@marketplace` is usable from the SDK when you supply its installation path in `plugins`. Check `~/.claude/plugins/` to find it, and spell out the home directory, since the SDK does not expand tilde paths.

**The plugin is absent, and it has no `plugin.json`.** The missing file is not in itself the fault. The manifest at `.claude-plugin/plugin.json` is optional, and Claude Code auto-discovers components from the directory layout when there is none. Confirm that the path exists, is readable and points at the plugin's root directory. If a manifest is present, make sure its JSON is valid. The init message's `plugin_errors` field gives the reason for a failed load.